**Decision guide: does NetSuite Finance Analyst fit the task?**

Three questions help a finance team judge whether the NetSuite Finance Analyst plug-in, found in the Claude plugin marketplace on claude.com, matches its work.

**1. Is the data in NetSuite?** The plug-in's listing says that it provides Director-level finance analysis, and that this analysis is done on live NetSuite data. A team whose figures are held in NetSuite meets this first test.

**2. Is the NetSuite AI Connector Service available?** The plug-in requires that service. A team without it has not yet met the plug-in's stated requirement.

**3. Is the task among those the listing names?** The table pairs common needs with the listed coverage, all of it on live NetSuite data.

| The team needs to | The listing names |
|---|---|
| Report on financial results | Financial reporting |
| Close an accounting period | Period-close activities |
| Examine differences between figures | Variance reviews |
| Look at how long balances have been outstanding | Aging reviews |
| Check that records agree | Reconciliation reviews |
| Report on cash | Cash reporting |
| Give the board a written account | Board-ready financial narratives with clear next actions |

Consider a team that keeps its books in NetSuite, has the NetSuite AI Connector Service, and must close a period and then brief its board. All three answers are yes: period-close activities and board-ready narratives both fall within the coverage that NetSuite Finance Analyst lists.